An anchor or a `window.open` call, paired with a native interception policy, is the preferred way to handle opening links in an Android virtual-agent integration, according to the partner-built Zoom plugin in Anthropic's knowledge-work-plugins repository. That combination is recommended over making `{"cmd":"openURL"...}` the primary flow. The plugin's virtual-agent skill gives this advice on its Android troubleshooting page, under a heading that marks the `openURL` path as deprecated.